`auth_token` on `AsyncAnthropic` and `environment_key` on `EnvironmentWorker` receive the same value in a Python worker for a self-hosted Claude Managed Agents environment. That value is the environment key, a credential of the form `sk-ant-oat01-...`. You generate it in the Console on the environment's page and provide it as `ANTHROPIC_ENVIRONMENT_KEY`.

```python
environment_key = os.environ["ANTHROPIC_ENVIRONMENT_KEY"]
environment_id = os.environ["ANTHROPIC_ENVIRONMENT_ID"]
async with AsyncAnthropic(auth_token=environment_key) as client:
    worker = EnvironmentWorker(
        client,
        environment_id=environment_id,
        environment_key=environment_key,
        workdir="/workspace",
    )
```